# How to set machine-wide Claude Desktop policies on Windows

These steps are for administrators on a Team or Enterprise plan. Claude Desktop settings on Windows are deployed with Group Policy or Intune policies, and the PowerShell below shows the registry values involved.

**1. Pick the level.** Use HKLM (machine-wide), the recommended level, rather than HKCU (per-user). Machine settings win when both exist, and Claude Desktop skips `HKEY_CURRENT_USER\SOFTWARE\Policies\Claude` whenever `HKEY_LOCAL_MACHINE\SOFTWARE\Policies\Claude` holds any value.

**2. Create the key and write the values.** Boolean and integer policies are DWord values.

```powershell
New-Item -Path "HKLM:\SOFTWARE\Policies\Claude" -Force
Set-ItemProperty -Path "HKLM:\SOFTWARE\Policies\Claude" -Name "disableAutoUpdates" -Value 0 -Type DWord
Set-ItemProperty -Path "HKLM:\SOFTWARE\Policies\Claude" -Name "autoUpdaterEnforcementHours" -Value 72 -Type DWord
Set-ItemProperty -Path "HKLM:\SOFTWARE\Policies\Claude" -Name "isClaudeCodeForDesktopEnabled" -Value 1 -Type DWord
```

**3. Check what each line does.**

- `disableAutoUpdates` is a Boolean whose default is false. Turn it on when your MDM (device management tool) controls Claude Desktop versions. If the app should update itself after a one-time provisioned install, leave it unset.
- `autoUpdaterEnforcementHours` takes an integer from 1 to 72 and defaults to 72. It is the number of hours before Claude is forcefully restarted to apply a prepared update.
- `isClaudeCodeForDesktopEnabled` enables Claude Code access in the desktop app. The matching key for Cowork access is `secureVmFeaturesEnabled`. Both are Booleans that default to true.

Enterprise plan owners can also find the two update controls in Organization settings (beta).